**`role: "system"` messages for new instructions**

A `role: "system"` message is an entry in a Claude API conversation that Claude treats as coming from the operator, meaning the developer who sends the requests. On a model that accepts system messages, appending one changes instructions mid-conversation while the top-level system prompt stays identical on every request. This matters on models with preserved thinking, such as Claude Opus 5.6, where editing the system prompt can invalidate the thinking after it.

```json
{
  "role": "system",
  "content": "Plan mode is off. You can edit files."
}
```